# Code review: moving a self-hosted runner off the Anthropic git proxy

**Context:** This change is for a Claude Code self-hosted environment (public beta, Team and Enterprise plans) whose runners had Anthropic serve git for their sessions. The author wants the runner to use its own credentials, kept in `~/.gitconfig`. The proposed steps, run while the old runners are still up:

```bash
cp ./our-gitconfig ~/.gitconfig
claude self-hosted-runner --environment-secret-file '/etc/claude/environment-secret' --base-dir '<writable-dir>' --lock-to-account '<your-email>'
```

**Comment 1: the variable may still be set.** Dropping `--use-anthropic-git-proxy` from the command is correct but incomplete. Remove `CLAUDE_RUNNER_USE_GIT_PROXY` from wherever the runner's environment defines it, such as a pod spec or Compose file. For this shell, add `unset CLAUDE_RUNNER_USE_GIT_PROXY`.

**Comment 2: the copy happens too early.** A runner started with the flag rewrites the global git config before each session, so a live one would overwrite the new file. Stop the runners first. Next, delete `$XDG_CONFIG_HOME/git` (`~/.config/git` by default), and then replace `~/.gitconfig`. If `GIT_CONFIG_GLOBAL` is set, replace the file that it names.

**Comment 3: cover every host.** Whatever credential the runner user's global config held before is gone, because the runner deleted the config while the proxy flag was on. Each git host that sessions use, github.com among them, needs credentials that work with no prompt. Shipping them in the image or using a `checkout` lifecycle hook are the alternatives to the global config.

**Comment 4: GitHub API access changes.** If the image omits the GitHub CLI, sessions may have relied on Claude Code's built-in `gh` (v2.1.287 or later, `gh api` only) for pull requests, comments and CI results. That tool is for runners that use Anthropic-managed git, which these runners no longer will.